**Briefing for Fable and Mythos users: running code with Claude**

Seven models in the Fable and Mythos families can use the code execution tool. On the Fable side they are `claude-fable-5`, `claude-fable-5-1` and `claude-fable-5-2`. On the Mythos side they are `claude-mythos-5`, `claude-mythos-5-1`, `claude-mythos-5-2` and `claude-mythos-preview`.

With the tool in a request, the model works in a secure sandboxed container. It can write code, run it through Bash and Python, execute system commands, and create or modify files. Typical uses are analyzing data, drawing visualizations, carrying out complex calculations and handling uploaded files, all within the API conversation. Container data is retained for up to 30 days, and the feature is not eligible for zero data retention (ZDR).

The tool is stable on four platforms: the Claude API, Claude Platform on AWS, Claude Models on Google Cloud (Anthropic managed) and Microsoft Foundry (hosted on Anthropic). Claude Mythos Preview has a shorter list, with code execution supported on the Claude API and Microsoft Foundry.

A request needs no `anthropic-beta` header, as this Python SDK call shows:

```python
client = anthropic.Anthropic()

response = client.messages.create(
    model="claude-fable-5-2",
    max_tokens=4096,
    messages=[
        {
            "role": "user",
            "content": "Use the code execution tool to find the median of [12, 7, 31, 5, 18]",
        }
    ],
    tools=[{"type": "code_execution_20250825", "name": "code_execution"}],
)

print(response.to_json())
```

Swapping the `type` for `code_execution_20260120` or `code_execution_20260521` doesn't introduce a header requirement either. Applications that already send one of the legacy code execution beta headers can keep it, because those remain valid opt-ins.